New server pods won't come up after a brewery's operations developer switches the batch-tracking agent to a company model relay. The self-hosted Claude Managed Agents settings on Kubernetes contain this block, but the key hasn't been stored anywhere yet:

```yaml
inference:
  credentials:
    supplier: env
    env: { var: LLM_GATEWAY_KEY }
```

A new server pod doesn't start while the `cma-server-upstream` Secret lacks the gateway key. The key has to go into that Secret before `helm install` or `helm upgrade` runs, under the name that `env` gives, which is `LLM_GATEWAY_KEY` here. The server chart then hands the variable to the servers. If the server values file has `earlierNames: true`, the Secret is named differently.

A Docker Compose install has a different step: you pass the variable to the server yourself.